# How to measure a Stage 6 monitoring loop

In Stage 6 (Maintain) of the AI-native SDLC playbook, a deterministic script invokes Claude when a metric breaches its control band (a range around the rolling mean), and Claude writes its diagnosis as `intent.md` into a triage queue. These steps show whether the loop is paying off.

1. **Rely on the records the loop already keeps.** Invocations, findings and triage decisions are logged with timestamps. The tier boundaries themselves are enforced from version-controlled config, with permissions and managed settings that deny the agent production access.

2. **Compute the leading indicator.** Take the breach timestamp and the incident's tier from the detection script's log, then measure how long it took for an `intent.md` to reach the triage queue. Set that figure against the old time from incident to post-mortem action.

3. **Compute the first lagging indicator.** Compare the triage queue with actual PR history to find what share of findings turned into merged fixes.

4. **Compute the second lagging indicator.** Count repeat incidents of the same class. The count should drop as shipped fixes add cases to the eval suite.

5. **Extend the harness to process metrics.** Control bands are not limited to production signals such as error rates. PR cycle time can be monitored the same way. When it trips a drift rule, a rule that catches slow movement which may never cross 3σ (three standard deviations above the mean), the agent writes a report for engineering leadership.